# Reading Managed Agents method signatures in the Go SDK

Management calls for Claude Managed Agents in the Anthropic Go SDK follow a pattern: a context comes first, a params struct comes last, and an ID may sit between them. All calls below are under the `client.Beta` namespace.

| Call | Positional ID | Params struct |
|---|---|---|
| `Environments.List` | none | `anthropic.BetaEnvironmentListParams{}` |
| `Environments.Get` | environment | `anthropic.BetaEnvironmentGetParams{}` |
| `Environments.Archive` | environment | `anthropic.BetaEnvironmentArchiveParams{}` |
| `Environments.Delete` | environment | `anthropic.BetaEnvironmentDeleteParams{}` |
| `Sessions.Delete` | session | `anthropic.BetaSessionDeleteParams{}` |
| `Sessions.Resources.Add` | session | `anthropic.BetaSessionResourceAddParams` with a file ID |
| `Sessions.Resources.List` | session | `anthropic.BetaSessionResourceListParams{}` |
| `Sessions.Resources.Delete` | resource (`sesrsc_...`) | `anthropic.BetaSessionResourceDeleteParams` with `SessionID` |

The three environment calls that target a single environment accept an empty struct as their final argument. `Environments.List` is the exception in that group, because it has only two arguments, the context and its params.

A resource is an item attached to a session, such as an uploaded file. The resource methods need more care than the rest: `Add` and `List` put the session ID in the positional slot, while `Delete` puts the resource ID there and moves the session ID into the struct. `Add` has a filled struct too: its `BetaManagedAgentsFileResourceParams` field holds `anthropic.BetaManagedAgentsFileResourceParams{FileID: file.ID}`.

Two similarly named deletes show the contrast:

```go
// Detaches one resource from the session
if _, err := client.Beta.Sessions.Resources.Delete(ctx, resource.ID, anthropic.BetaSessionResourceDeleteParams{
    SessionID: session.ID,
}); err != nil {
    panic(err)
}

// Deletes the session itself
if _, err := client.Beta.Sessions.Delete(ctx, session.ID, anthropic.BetaSessionDeleteParams{}); err != nil {
    panic(err)
}
```

Both calls discard the first return value here and inspect the error.